A plant with a working Oracle NetSuite connector should not be asked to find documents that the connector already covers. Claude for Manufacturing prevents this through ordering: its `onboarding` skill tests connectors in Step 1 and only then presents the grouped list of exact documents to drop in. Lines that a live connector makes unnecessary carry a tag such as `(skip — NetSuite is connected)`. This stage is Step 2, bulk document intake. It may be skipped and may be repeated later ("here's more"), and `reference/document-intake.md` holds its list, routing table and mining rules.